`getLatestTranscription()`, `getLatestTranslation()`, `getCurrentTranscriptionLanguage()` and `getCurrentTranslationLanguage()` are four getters on the transcription client of the Zoom Video SDK for Web, the object returned by `client.getLiveTranscriptionClient()`. The first two return the latest transcription and the latest translation. The other two return the languages currently used for transcription and for translation. The Zoom plugin's transcription guide calls all four with no arguments.

```javascript
const latest = transcriptionClient.getLatestTranscription();
const latestTranslation = transcriptionClient.getLatestTranslation();
const transcriptionLang = transcriptionClient.getCurrentTranscriptionLanguage();
const translationLang = transcriptionClient.getCurrentTranslationLanguage();
```